Three identifiers and a timestamp sit side by side in this example phase event from a Claude Managed Agents (beta) workflow run, the execution of a program that an agent wrote:

```json
{
  "type": "workflow_run.phase_started",
  "id": "sevt_01def...",
  "workflow_run_id": "wrun_01J8XkN5uT3vHpLqRfWdY2",
  "workflow_run_phase_id": "wrph_01Kd3a1f3",
  "processed_at": "2026-10-09T14:01:46Z"
}
```

One identifies the event itself, one the run, and one the phase. In the example, their prefixes tell them apart: `sevt_` for the event, `wrun_` for the run and `wrph_` for the phase. The timestamp field, present on every event of the example run, is `processed_at`.